Hassan supports developers at a university lab where some machines run old tool versions. A student followed Claude Code's own advice after a refused cloud review and got a confusing git failure:

```text
fatal: --unshallow on a complete repository does not make sense
```

The student had run `/code-review ultra` with a base branch that wasn't in the clone. That command starts an ultrareview, which needs a commit shared by both branches, and it answered `Could not find merge-base`. Before Claude Code v2.1.221, the hint suggested `git fetch --unshallow origin` for every base branch that Claude Code had fetched, and on a complete clone that command fails with the message above.

From v2.1.221, a fetched base branch gets that suggestion when Claude Code can't tell whether the clone is shallow. Otherwise the hint says the branch shares no history with HEAD and suggests passing the real base with `/code-review ultra <branch>`.